Duende Agent Skills, which has the identifier `duende-skills`, is a plugin for Claude Code. It appears in the plugin marketplace on claude.com, at claude.com/marketplace/plugins/duende-skills. According to that listing, the plugin supplies two kinds of components, skills and agents, and both are aimed at Duende development work carried out in Claude Code.